Aiko has a recipe-costing tool and two ideas for connecting it to Claude. She could run the integration on her company's hosting, or she could have each chef run it on their own laptop. She also hopes to be listed in Claude's directory one day.

Both ideas are MCP (Model Context Protocol) servers, of two kinds. A remote server runs on infrastructure the developer hosts and is reachable over the internet. Claude connects to it from every Claude app, and it's the recommended kind for a directory listing. A local server runs on the user's computer, and it can be packaged for the Claude desktop app as a desktop extension with MCPB.

Since Aiko wants the listing and wants chefs to reach the tool from any Claude app, she should host a remote server. The local route fits if she's packaging for the desktop app.